**Keeping an agent from going silent during a five-minute tool**

Suppose an agent built on the Claude API has a custom tool that runs for 5 minutes, and the agent goes quiet each time Claude calls it. The fix is to reply to the call right away, saying that the work has started, and to deliver the outcome when it's ready. That first reply is called a running result, and the feature is async tools. Before adopting it, check three things: the model supports async tools, you run your own tool loop, and any SDK or CLI that you use is on its latest version.